**Routing rules** in Claude for Government decide which organization a person lands in when they sign in. A new person who does not match any rule cannot sign in at all, so a tenant needs at least one rule that covers its users. To get started, a single rule is enough: one that maps the agency's main email domain to its main organization.